A session that does not join in the Zoom Video SDK UI Toolkit has one thing to check that the Zoom plugin's `ui-toolkit/web` skill singles out as the most common issue. The toolkit requires a token, and that token must be generated server-side. The skill's troubleshooting list therefore sends a developer with a session that fails to join to JWT (JSON Web Token) authentication.